Helping to analyze a legal research question is the first capability that the Descrybe Legal Engine listing in the Claude marketplace attributes to its connector. The Descrybe Connector gives Claude legal research tools for U.S. primary law, and the first name in its list of 13 tools matches that capability: `analyze_legal_question`.